**A code review note: branching on error wording in a Rust Claude client**

During review, a teammate spots logic that formats a Claude API error as a string and checks it for the word "timeout". The wording of an error message is not a safe basis for that decision. In the `anthropic` Rust crate, a timeout has its own variant, so the fix is a pattern match:

```rust
Err(CallError::Timeout(error)) => eprintln!("Timed out: {error}"),
```

The same rule covers errors returned by the API. Match `CallError::Api(error)` and compare `error.kind()` with an `ApiErrorKind` value. Both types come from `use anthropic::{ApiErrorKind, CallError};`.